Kwame looks after the container platform at a fintech startup. His probe on a Claude Code host stayed green all afternoon, yet the machine was failing to poll Anthropic for work.

The probe did what it can do. In a Claude Code self-hosted environment (public beta, Team and Enterprise plans), the runner that executes cloud sessions serves `GET /healthz` on its configured health port. The endpoint becomes available after the runner has registered and completed its startup checks. After that point it answers `200 OK` as long as the process is alive, regardless of how the poll loop is doing, so an HTTP probe on it catches a dead process and nothing else. Kwame can keep it as a liveness check. For polling problems he should alert on the `last_poll_age_ms` field in the response body.